**I copied an Anthropic Java SDK example and it won't compile on my older JDK. It has `void main()` with no class and something called `IO.println`. What am I looking at?**

Anthropic's Java examples are written as JDK 25 compact source files, a format with a bare `void main()` entry point, and they use `IO.println()` for output. The SDK itself supports Java 8 and later. For an earlier JDK, make two edits: swap `IO.println(...)` for `System.out.println(...)`, and move the body into `public static void main(String[] args)` inside a class.

```java
public class Example {
    public static void main(String[] args) {
        // the example's body goes here
        System.out.println("Hello");
    }
}
```

Leave the Claude API calls unchanged, as they are the same on each supported JDK.